**Q: Okay, I've added my GitHub repository to Claude. What's a sensible first thing to ask to try it out?**

Ask something whose answer depends on the code you added, since that context is what Claude's GitHub integration supplies. Two prompts that fit well:

- "Explain how request authentication works in this repository"
- "Where is the retry logic, and what happens when it gives up?"

Each of these points at behavior written in your files, which is the material Claude has. Avoid testing it with questions about commits, pull requests, issues, or repository metadata. The integration gives Claude file names and contents only, so those topics aren't part of what it can see.